**Design note: a hand-maintained model list for an internal Python tool**

*Context.* Our tool lets staff pick a Claude model from a menu. It calls Claude Models on Google Cloud (Google managed), which Google runs within Agent Platform, using the Anthropic Python SDK installed with `pip install -U "anthropic[vertex]"`.

```python
from anthropic import AnthropicVertex

project_id = "MY_PROJECT_ID"
region = "global"

client = AnthropicVertex(project_id=project_id, region=region)
```

*Constraint.* The Models API is among the endpoints that this offering doesn't support, so the menu can't be filled from it.

*Decision.* We keep the menu entries in our own configuration, and a named owner reviews them against Google Cloud's page called "Anthropic Claude models on Agent Platform", found at https://docs.cloud.google.com/gemini-enterprise-agent-platform/models/partner-models/claude. The owner uses it to answer two questions about each entry: on what date does this model retire, and does a given region carry it? The second question has to be asked again whenever someone proposes replacing `"global"` with a specific region.

*ID format.* Entries copied from code written for the other offering, Claude Models on Google Cloud (Anthropic managed), may need editing. For a model earlier than Claude 4.6, the hyphen ahead of the snapshot date becomes `@`. Claude Haiku 4.5 is therefore stored as `claude-haiku-4-5@20251001` rather than `claude-haiku-4-5-20251001`.

*Backup model.* Server-side fallback through the `fallbacks` parameter is also unsupported here. We use the client-side fallback pattern instead, so fallback is handled in our code. The backup model goes through the same review on Google Cloud's page as the primary one, for both its retirement date and its regional availability.

*Out of scope.* Google Cloud manages rate limits and quotas for this offering. Requests for an increase follow its "Quotas for Anthropic Claude models" page and aren't tracked in the menu configuration.